A dental practice manager finds a receipt for office supplies in the month's payables and cannot tell whether the supplier still needs money. The purchase was made on the company card and came through Expensify. The ap-processor skill in Anthropic's small-business plugin treats a card charge from Ramp or Expensify as already paid. Its coding rules tell Claude to code the charge to the right account and not to stage a payment, meaning not to line one up to go out. The reason is direct: "Paying it again is a real duplicate payment." The office supplies get their account code so the books are complete, and no second payment is prepared for the supplier.